**Writing an enum for a Claude API user profile's enforcement state. Is it just banned or not banned?**

No, `enforcement_status` has three documented values. The field summarizes the profile's open enforcement actions, meaning the restrictions or bans that Anthropic has placed on it:

- `banned`: a ban is open.
- `restricted`: an action other than a ban is open.
- `unrestricted`: no action is open.

Give the enum a fallback too, because any value outside these three should be handled as `restricted`. In Python:

```python
def normalize(status: str) -> str:
    if status in ("banned", "unrestricted"):
        return status
    return "restricted"
```

The field is missing from responses when the request's `anthropic-beta` header has `user-profiles-2026-09-04` or an earlier user profiles beta, so remove that beta before relying on it.